**Checking whether a Bedrock agent's `glob`, `grep` or `read` tool is on**

To see in Terraform whether a Managed Agents agent on Amazon Bedrock has its `glob`, `grep` or `read` tool enabled, and which permission policy governs that tool's execution, two values are available per tool. One is the Boolean `enabled`, and the other is the nested `permission_policy` of type Attributes. Both are read-only, and these three tool configs carry nothing else. They sit under `tools.agent_toolset_20260401.configs` in the `anthropic_beta_bedrock_agent` data source of the Anthropic Terraform provider, which is beta pre-release software.

```
tools.agent_toolset_20260401.configs.glob.enabled
tools.agent_toolset_20260401.configs.grep.permission_policy
```